A Bash or Monitor command that is too complex for Claude Code to analyze is categorized as `"static_analysis"` in the OpenTelemetry `claude_code.safety_event`. The prompt to run a command outside the sandbox is `"sandbox_override"`, and a refusal that fits no other value is `"other"`. All three are explained by `reason_code`. A built-in check, for instance on a Read, Edit, or Write beyond your working directories, is `"safety_check"`, and that category uses `circuit_breaker` for its detail. You see these values only from v2.1.307 through v2.1.311, since later versions stopped sending the event.